To set the outer limit on which repositories Claude can reach from Slack, look outside the Claude Tag admin page. A narrower scope there can only add access: an access bundle (a named package that can include repository grants) bound to a workspace or channel puts repositories on top of what was granted for all of Slack or the workspace, so those broader grants are a minimum. For Claude Tag, on Team and Enterprise plans, the true upper bound is the Claude GitHub App installation's repository selection, set on github.com.